**Showing model, folder and cached git state in Claude Code's status line**

A caching status line script for Claude Code always shows the model name in brackets and the current folder, then adds the branch with staged (`+`) and modified (`~`) counts only if a branch was cached. The git values come from the cache file. The other two come from the JSON that Claude Code sends on stdin: the folder is the base name of `workspace.current_dir`, and the model is `model.display_name`. In Python:

```python
model = data['model']['display_name']
directory = os.path.basename(data['workspace']['current_dir'])

if branch:
    print(f"[{model}] 📁 {directory} | 🌿 {branch} +{staged} ~{modified}")
else:
    print(f"[{model}] 📁 {directory}")
```